Finding literature on a topic, checking a reference list and working out who is active in a field are three research tasks that Claude can learn from a single marketplace plugin. Each task draws on an index of scholarly research that, according to the plugin's listing, is free, open and covers the world's research. The index is called OpenAlex, and the Claude marketplace plugin that searches it carries the same name.